**`memory_store_id` and `memory_version_id` in Redact a Memory Version**

`memory_store_id` and `memory_version_id` are the two path parameters of Redact a Memory Version, a beta endpoint of the Claude API. Both are strings. `memory_store_id` is the ID of the memory store that holds the version and has the form `memstore_...`. `memory_version_id` is the ID of the memory version to redact, in the form `memver_...`. A memory version is one recorded change in a memory's history. The two values fill the placeholders in this path:

```
POST /v1/memory_stores/{memory_store_id}/memory_versions/{memory_version_id}/redact
```